**Worked example: Claude Code on a team that uses GitLab and a gateway**

Suppose a developer's repository is hosted on GitLab, her team reviews code at a custom code-review URL, and model requests go through a gateway configured with `ANTHROPIC_BASE_URL`. Changes in Claude Code 2.1.118 and 2.1.119 touch each part of this setup.

She starts from a merge request. Since 2.1.119, `--from-pr` accepts a GitLab merge-request URL, and it takes Bitbucket pull-request and GitHub Enterprise PR URLs as well. When output contains a shorthand link in the form `owner/repo#N`, the link uses the host of her git remote. Before 2.1.119 such links always pointed at github.com.

Next she adjusts the footer. The `prUrlTemplate` setting, new in 2.1.119, sends the PR badge to her team's review URL instead of github.com. If she prefers a startup logo without the working directory in it, the `CLAUDE_CODE_HIDE_CWD` environment variable from the same release hides it.

She opens `/model` to choose a model. Because she is using a custom `ANTHROPIC_BASE_URL` gateway, the picker honors `ANTHROPIC_DEFAULT_*_MODEL_NAME` and `_DESCRIPTION` overrides, a behavior introduced in 2.1.118.

During the session she brings in a second directory with `/add-dir`. The following day she launches Claude Code from that second directory. Since 2.1.118, `--continue` and `--resume` find sessions that added the current directory through `/add-dir`, so yesterday's session can be found from there.